**Q: What does the reply look like when I ask Claude for Manufacturing "can you connect X"?**

Step 4 of the plugin's `custom-connector` skill sets five parts, in order, for a plan or "can you connect X" request:

1. The recommendation for each system in plain words, why, and that it is conditional.
2. Honest connection status: nothing is connected, what the run confirmed, what is still open.
3. Three first questions, each labelled with who answers it.
4. A short comparison of manual, export and API.
5. Where the connection plan is saved.

The reply skips any tier-by-tier walk through the access options and runs about 250 words before the comparison table. It never claims a check that the plan does not show.